Volunteers at a youth soccer league ask a scheduling bot everything from "What time is Saturday's match?" to "Can we swap three fields without double-booking a referee?" The developer wrote a crude check that counts words and, for long messages, tells the model to reason carefully first. It often guesses wrong.

With Claude Haiku 5.5 (`claude-haiku-5-5`), that decision belongs to the model. Claude Haiku 5.5 uses adaptive thinking, meaning it determines for itself when to think and how much thinking a request needs. Adaptive thinking is on by default for this model, so the developer does not have to enable anything. This differs from extended thinking, the manual `budget_tokens` mode on earlier models. If the overall amount of thinking needs adjusting, the developer steers it with the `effort` parameter, which defaults to `medium` on the Claude API.